Suppose a developer using the Claude Agent SDK wants to ask users something specific, such as which project to open. That question belongs in the application's own logic. The SDK's clarifying-question tool works in the other direction, because Claude is the one who produces the questions and the options to pick from. That tool is `AskUserQuestion`.